**Allowing one git subcommand instead of all of git**

To let Claude Code run `git log` commands unprompted without approving the rest of git, the word `log` has to appear ahead of the wildcard: `Bash(git log *)`. Dropping it, as in `Bash(git *)`, permits every git command, because only the text preceding the first wildcard is fixed. Claude Code also warns at startup when an allow rule like `Bash(git * main)` puts the wildcard where the subcommand should be. The guideline for Bash permission rules is to place the `*` after the subcommand.